SEP-2596, the Model Context Protocol's Specification Feature Lifecycle and Deprecation Policy, is a Final Process SEP created on 2026-04-17. It says that removing a Deprecated MCP feature does not need a SEP of its own. Once the feature's minimum deprecation window (the period it must stay Deprecated, normally at least twelve months) has elapsed, the Core Maintainers carry out the removal at their discretion. They do so during release preparation and under MCP's governance decision process.